**A Claude Managed Agents session has a $10 cap and has used $6 so far. What values am I allowed to change the cap to?**

Any value above $6. UpdateSession (`POST /v1/sessions/{session_id}`) moves an existing `budget` cap in either direction, under one condition: the new value must exceed the list cost that the session has already consumed. Raising it to $20 qualifies, and so does lowering it to $8. Neither $5 nor exactly $6 does.

Mind the unit, because the budget amount is in cents. "500" means $5, so your $8 cap is "800" and the $20 cap is "2000". This works only for a session created with a budget, since one can never be added afterwards. Managed Agents is in beta and uses the `anthropic-beta: managed-agents-2026-04-01` header.